Members of an astronomy club question a Python bot about past observing sessions, and each search pulls pages of old logbooks into the conversation. The developer wants those results marked for prompt caching while the SDK still drives the loop.

With the Python SDK's tool runner (beta), `runner.generate_tool_call_response()` supplies the pending results as a dict shaped `{"role": "user", "content": [...]}`. Call it when the stop reason is `"tool_use"`, edit the blocks, then append.

```python
for message in runner:
    tool_response = None
    if message.stop_reason == "tool_use":
        tool_response = runner.generate_tool_call_response()

    if tool_response is not None:
        for block in tool_response["content"]:
            if block["type"] == "tool_result":
                block["cache_control"] = {"type": "ephemeral"}
        runner.append_messages(message, tool_response)
```

`runner` comes from `client.beta.messages.tool_runner(...)`. The `append_messages()` call receives the assistant message together with the edited response, and it keeps the runner from appending the original version.